**Shares and the total gain**

Shares, in the report of a measured latency search on a Claude API workload, describe how a result's seconds, quality and cost per task move when one kept change is removed and the others stay on. They are not slices of a whole. Latency changes interact with one another, and each share is measured in the presence of all the remaining changes, so adding the shares together can give a figure different from the result's overall gain against the baseline, which is the setup in use today.